**Incident review (illustrative): a lost `data/` directory on Docker Compose**

A team ran a Claude Enterprise MCP tunnel on two Docker Compose hosts. The setup component issued the server certificate on the first host, and the added host held a copy. The same steps apply to a research preview tunnel only on release 3.0.0 or later.

**What happened.** The certificate had expired, and the first host had lost all of `data/`. Docker reported `bind source path does not exist`.

**Recovery, in order.**

1. The team created the data directory again, which comes before any renewal step.
2. One engineer proposed renewing on the added host. The proposal was dropped, because an added host doesn't renew. Renewal belongs on the first host, followed by a copy.
3. They checked the last setup run, since a failed one has to be run again before renewal.
4. In the first host's deployment directory, they ran:

```bash
docker compose run --rm -T setup renew-cert --output=dir:/data --renew-before=720h
```

5. The log showed `run init first`. That message and `setup did not finish the change to a new CA` share a fix that depends on who created the certificate authority (CA). Here it was the setup component, so setup needed a new token. A team that created its own CA would run setup again with no token.
6. They repeated the renewal, knowing it would skip if setup had issued a new certificate.
7. They copied the new certificate to the added host and checked the renewal schedule.

**Scope.** Operators who issue the server certificate themselves skip the setup component's renewal steps and renew it on their own.